A veterinary clinic's appointment app has two model IDs in its configuration file: `claude-sonnet-4-20250514` answers pet owners' questions, and `claude-opus-4-20250514` writes treatment follow-up notes. The maintainer wants to know whether either ID has an end date before planning the next quarter.

Both did. On April 14, 2026, Anthropic announced the deprecation of Claude Sonnet 4 and Claude Opus 4, and it scheduled their retirement on the Claude API for June 15, 2026. The deprecation was the advance notice, and retirement was the later date to plan around.

Each model had its own recommended replacement:

| Deprecated model | Recommended target |
| --- | --- |
| Claude Sonnet 4 (`claude-sonnet-4-20250514`) | Claude Sonnet 4.6 |
| Claude Opus 4 (`claude-opus-4-20250514`) | Claude Opus 4.8 |

For the clinic, that meant moving the question feature to Claude Sonnet 4.6 and the follow-up notes to Claude Opus 4.8.